List User Profiles (`GET /v1/user_profiles`), a beta endpoint of the Claude API, returns an object with two fields. `data` is an array of `BetaUserProfile` objects, the user profiles on the current page. `next_page` is either a cursor string that identifies the following page or `null` when there are no more results. The cursor goes into the `page` query parameter of the next request.